Volatile text in a tool description counts as a re-render under preserved thinking on the Claude API. Refreshed tokens, dates, live listings and version strings all qualify. Preserved thinking applies to Claude Fable 5.2 and 5.1, Claude Mythos 5.2 and 5.1, Opus 5.5+, Sonnet 5.5+ and Claude Haiku 5.5. On these models, each `thinking` block's `signature` records the set of `tools` along with the system prompt and earlier messages, and the API requires a match when the block is replayed. Every tool's description and schema text therefore stays identical from the conversation's first request to its last.